**Q: My understanding is that Zoom Scribe only does batch jobs, with no way to transcribe a file in one call. Correct?**

No, there is a synchronous option. According to the Scribe API reference in the partner-built Zoom plugin for Claude, the Zoom AI Services Scribe API has six endpoints. One of them is the synchronous transcription endpoint, `POST /aiservices/scribe/transcribe`, whose operation ID is `createFastAsr`. The remaining five handle batch jobs and all live under `/aiservices/scribe/jobs`. They let you submit a job, list jobs, check a job's status, cancel a job and list the files that belong to a job.